The interface of a home-renovation estimator has a checkbox labeled "reason first", wired to a token allowance on Claude Haiku 4.5. The developer is adding newer Claude models and expects the checkbox to mean the same thing for all of them.

It does not, because two thinking modes are involved. Legacy Claude Haiku 4.5 uses extended thinking, the manual `budget_tokens` mode found on earlier models. The current lineup uses adaptive thinking, which lets the model decide how much to think and is steered by effort.

On Claude Fable 5.2, Claude Opus 5.6 and Claude Sonnet 5.6, adaptive thinking is always on, so an on/off checkbox makes no sense for those three. Claude Haiku 5.5 uses adaptive thinking as well. An effort selector suits the four current models, while the budget control stays with Claude Haiku 4.5.